Three cooperating agents prepare a weekly report for a gym chain: one pulls memberships, one reads class bookings, one writes the summary. The developer wonders whether the owner's booking-system login must be handed to each agent separately.

It does not. In a multiagent session on Claude Managed Agents (beta, header `managed-agents-2026-04-01`), vault credentials apply to every thread. A vault is the collection of credentials for one end user, and it is passed once through `vault_ids` when the session is created.

Who uses the login depends on the agent definitions. An agent whose own definition declares the matching MCP server, meaning the server at the credential's `mcp_server_url`, authenticates with that credential. The developer therefore stores the booking token in the owner's vault, references the vault at session creation, and declares the booking MCP server in the definition of the agent that reads class bookings.